Whether two proteins physically interact is either true or false, and the answer stays fixed for the length of a project. The same holds for whether unknown cell types exist, whether a given gene regulates the studied process, whether a pathway operates in the chosen organism, and whether an effect is large enough to detect. The Risk Assessment and Assumption Analysis skill in Anthropic's Bio-Research plugin groups such unchanging facts about biological reality under the label Type A.